A new regulator, a new consent decree or a new general counsel can shift a company's risk posture, and the README of Anthropic's claude-for-legal Product Counsel Plugin treats such a change as a reason to run setup again. Its warning is that an error in one place makes every review wrong. That place is the risk calibration table, which the README calls "the whole thing."